**Q: Which part of Windsor.ai for Search Ads do I use to rank campaigns or see performance trends, and what metrics does it know?**

That is the `search-ads-insights` skill. It reports, ranks, compares and trends search ads performance through Windsor.ai on all three platforms that the plugin covers: Google Ads, Microsoft Ads (Bing Ads) and Yahoo! JAPAN Ads. The metrics named in its description include spend, clicks, impressions, CTR, CPC, conversions, CPA and ROAS. Making changes to accounts is the job of a different skill in the Windsor.ai for Search Ads plugin, `search-ads-manage`.